**Everything in our `inference` namespace should be able to call Claude, and a second namespace is coming soon. One broad SPIFFE rule for both?**

Use one rule per namespace. With Workload Identity Federation for the Claude API, you cover a namespace by matching on a path segment of the SPIFFE ID. A `subject_prefix` of `spiffe://prod.example.com/ns/inference/*` matches all workloads registered under `inference`, which is appropriate only when each of them should map to the same Anthropic service account.

When the next namespace arrives, give it its own federation rule and its own Anthropic service account, and leave the first rule's prefix as it is. Set `audience` on both rules, for example `https://api.anthropic.com`.